`ZoomVideoSDKSessionContext` is the object passed to `joinSession` in the quick start of the Zoom plugin's `video-sdk/linux` skill. It carries the session name, the user name, a JWT in `token`, and audio and video options. For headless use of the Zoom Video SDK on Linux, `virtualAudioSpeaker` is set to a virtual audio speaker object.

```cpp
ZoomVideoSDKSessionContext ctx;
ctx.sessionName = "my-session";
ctx.userName = "Linux Bot";
ctx.token = "jwt-token";
ctx.audioOption.connect = true;
ctx.audioOption.mute = false;
ctx.videoOption.localVideoOn = false;

// For headless: Virtual audio speaker
ctx.virtualAudioSpeaker = new VirtualSpeaker();
```